**I'm new to building MCP servers. Would one big tool that takes free-form text and handles flights, email and calendar be okay, or is there an expected shape?**

There is an expected shape. Model Context Protocol (MCP) tools are schema-defined interfaces that models can call, and each tool performs a single operation with typed, clearly defined inputs and outputs. MCP uses JSON Schema for validation.

For a travel assistant, that means separate tools such as `searchFlights`, `createCalendarEvent`, and `sendEmail`. Each one describes its own inputs. A flight search might declare its date like this:

```json
"date": {
  "type": "string",
  "format": "date",
  "description": "Travel date"
}
```

One operation per tool, with its schema spelled out, is the MCP design.